**Which desktop tools hand structured data back, and what does Claude end up seeing?**

Three tools do, in the beta computer toolset of the Python and TypeScript SDKs. Both `screenshot` and `zoom` return a `BetaScreenshotResult`, and each one reaches Claude as a single image block. `cursor_position` returns a `BetaComputerCursorPositionResult`, which arrives as text shaped `X={x},Y={y}`, so a cursor at 640, 360 reads `X=640,Y=360`. In this TypeScript driver, `this.display` is your own desktop controller:

```typescript
protected override async screenshot(
  ctx: BetaToolsetCallContext,
  input: BetaComputerScreenshotInput
): Promise<BetaScreenshotResult> {
  return { data: await this.display.pngBase64(), mediaType: "image/png" };
}

protected override async cursor_position(
  ctx: BetaToolsetCallContext,
  input: BetaComputerCursorPositionInput
): Promise<BetaComputerCursorPositionResult> {
  const { x, y } = await this.display.cursor();
  return { x, y };
}
```